**How to scope a department merger in Claude Enterprise**

When two departments combine, their groups, Claude Code managed settings, project tags, and spend limits may all need updating. The steps below name the Enterprise Admin API key scope (permission) behind each action. Write scopes here do not cover read endpoints, so each step lists both.

1. **Combine the groups.** Read both groups and their members with `read:rbac_groups`. Use `write:rbac_groups` to rename the surviving group, add the other group's members to it, and delete the old one. The member scopes `read:members` and `write:members` are separate and do not include group management.

2. **Update Claude Code managed settings.** These apply organization-wide or by group. In the beta Claude Code Managed Settings API, `read:claude_code_managed_settings` shows which mode is in force, the group order, each group's settings, and the defaults for everyone else. `write:claude_code_managed_settings` can replace the surviving group's settings, delete the other group's settings, and change the order. It can also create group settings, switch modes, and set, replace, or clear the defaults. Create the key in the organization you intend to change, because both scopes act only there.

3. **Retag projects.** In the beta Admin API for project tags, find projects carrying the old value with `read:project_tags`. Then add the new value to the tag's list and set it on those projects with `write:project_tags`. Both scopes act across the organization, private projects included.

4. **Align spend limits.** `read:spend_limits` returns each member's applicable limit and members' increase requests. `write:spend_limits` sets or clears per-user limits and approves or denies the requests.